`req.headerConfig` is the property through which the `tokenCheck` middleware in the Zoom plugin's S2S (Server-to-Server) OAuth with Redis example hands the access token to route handlers. The middleware sets it to an object holding a Bearer `Authorization` header and then calls `next()`:

```javascript
req.headerConfig = {
  headers: {
    Authorization: `Bearer ${token}`
  }
};

next();
```

Handlers then give `req.headerConfig` straight to axios as the request config.